Lucía uses Claude Code through Amazon Bedrock and tests firmware on real hardware. Flashing a board and checking it takes about twenty minutes, so she sets a timer and sends throwaway messages to keep her cached context from expiring.

The prompt cache TTL, meaning how long cached content lasts, is 5 minutes by default. Setting `ENABLE_PROMPT_CACHING_1H` to `1` makes Claude Code request a 1-hour TTL instead, which spans her test cycles:

```bash
export ENABLE_PROMPT_CACHING_1H=1
claude
```

The variable is intended for users of an API key, Amazon Bedrock, Google Cloud's Agent Platform, Microsoft Foundry, and Claude Platform on AWS. The longer lifetime has a price: 1-hour cache writes are billed at a higher rate.